**Q: How many tools does the RingCentral Phone plugin for Claude list, and which ones start with "get_my"?**

The RingCentral Phone listing on the Claude marketplace names 24 tools in total. Seven of them begin with the prefix `get_my`:

- `get_my_call_activity`
- `get_my_call_insight`
- `get_my_call_recording_metadata`
- `get_my_communication_inbox`
- `get_my_message_detail`
- `get_my_phone`
- `get_my_sms_thread`

The list opens with a tool called `about_ringcentral_mcp_tools`. The other 16 are `list_message_store_records`, `list_user_call_log`, `message_store_create_smsmessage` and 13 tools whose names start with `platform_`. RingCentral Phone is a beta that helps individual users manage their personal RingCentral calls, SMS and voicemail directly from Claude.